**Turn off for everyone (Enterprise Admin Console)**

**Turn off for everyone** is a button under a feature's switch on the **Capabilities** or **Connectors** page of the Enterprise Admin Console for Claude Desktop 3P. Turning the switch off doesn't remove the feature from a group whose permission policy keeps it on. Click **Turn off for everyone** and then **Save changes** to turn it off for those groups too. The switches under **Allowed surfaces**, such as the one for Code, don't have this button, so change the group's policy instead.